**A Claude connector aimed at finance and operations teams**

Finance and operations teams that depend on reliable numbers, and that want to have their reporting under control, are the audience for a connector in the Claude marketplace. Through it they can query their business data from Claude and build dashboards, automations and internal apps. The connector is Millentic, and a Millentic account is required in order to use it.